**Q: Who has to sign off when a pull request edits `CODEOWNERS` or the approvals policy? Is it always an independent reviewer?**

Not always. Claude Approvals calls these protected files, meaning files that control how pull requests are reviewed, and the requirement depends on your rules:

- If a rule covers the protected file, the change needs at least one person with write access.
- If no rule covers it, the change can need one person, or nobody.
- If the pull request changes a policy or classifier file in observe mode, where the **Claude Approvals** check shows what the rules would decide, it can need one person.

The person that Approvals asks for can be the pull request's author, so this requirement alone doesn't guarantee an independent reviewer.